The Claude in Chrome side panel opens when you click the Claude icon in the Chrome toolbar, and it stays visible while you browse. Claude sees what is on the current page and can act on it by reading, clicking, typing, navigating, and filling forms. The panel is a good fit for in-the-moment browsing tasks: summarizing or comparing what is open across your tabs, pulling details off a page into a note, doc, or form, or walking through a task on a site step by step while you watch. It is available on paid plans.